A text block in a Claude response may cite nothing, and the Anthropic C# SDK represents that case with null. A `foreach` run directly on the null value would fail, so the loop needs a guard. Writing `foreach (var citation in text.Citations ?? [])`, where `text` is a `TextBlock`, falls back to an empty collection and skips the loop body. The nullable property being guarded is `TextBlock.Citations`.